`id` and `version` inside a session's `agent` object continue to name the base agent when that session was created with `agent_with_overrides` in Claude Managed Agents (beta). The base agent is the stored, versioned agent that the session references. The rest of the returned `agent` object shows the configuration after overrides were applied, so an overridden `model` or `system` appears with the session's value. One response therefore reports both what the session runs with and which agent version it started from.